A tax preparer's Excel workbook has 60 labeled addresses, but a test read in Python returns several extra lines at the bottom with nothing in them. He wonders whether those blanks will turn into junk contacts in TRES Finance.

The tres-import-contacts skill in the TRES Finance plugin for Claude Code filters them out. It reads XLSX files with openpyxl, a Python library pinned at `openpyxl==3.1.5`, and it notes that openpyxl reads empty rows at the end of an XLSX sheet. These trailing rows come back filled with `None`, Python's marker for no value.

The skill's rule is to skip any row where all values are `None` or empty. The filtering happens while the file is read and parsed, before rows are validated and sent, so the preparer does not have to clear the bottom of the sheet by hand.